**Response shape when fetching an RBAC Group's Claude Code managed settings**

*Writing a parser. What fields come back?*

The Claude API's Get RBAC Group Claude Code Managed Settings endpoint (`GET /v1/organizations/claude_code/managed_settings/rbac_groups/{rbac_group_id}`) returns a `BetaClaudeCodeRBACGroupManagedSettings` object with six fields: `type`, `created_at`, `rbac_group_id`, `rbac_group_status`, `settings` and `updated_at`. The value of `type` never varies; it is always `claude_code_rbac_group_managed_settings`. Allow for `settings` being either a map or `null`. A 200 response looks like this:

```json
{
  "created_at": "2019-12-27T18:11:19.117Z",
  "rbac_group_id": "rbac_group_012rppKaSVsmTo6NqRDXQXNF",
  "rbac_group_status": {
    "type": "active"
  },
  "settings": {
    "foo": "bar"
  },
  "type": "claude_code_rbac_group_managed_settings",
  "updated_at": "2019-12-27T18:11:19.117Z"
}
```

This endpoint is part of the Claude Code Managed Settings API, which is in beta and restricted to Claude Enterprise organizations.